The `slack` and `settings` arguments drive channel setup in the Claude Tag API (beta, Claude Enterprise only), which configures Claude in Slack. `slack` takes Slack's workspace ID plus the channel ID found in the channel's details in Slack. `settings` takes the values to store. In Python:

```python
client = anthropic.Anthropic()

channel = client.beta.organization.claude_tag.slack_channels.create(
    slack={"workspace_id": "T01ABCD2EFG", "channel_id": "C05HJKL6MNP"},
    settings={"instructions": "Answer in the language of the question."},
)
```

On a channel that is already set up, the call replaces the settings sent and keeps the rest.